**Q: Is `extraHeaders` the last word on every header in the Anthropic PHP SDK, or are there ones it won't change?**

For most headers it wins. A value that you pass in `RequestOptions::with(extraHeaders: ['my-header' => 'value'])` replaces the header with that name, including a header the SDK sets by default.

Some headers are exceptions. `Authorization` is one example: when the client obtains its token from a CLI sign-in or from Workload Identity Federation, the SDK sets that header itself.

Beta features have their own route as well. Don't add an `anthropic-beta` header through `extraHeaders`. Call a beta method and list the betas in its `betas` parameter.